To work with tags in the macOS Drafts app, an AI assistant can call `drafts_list_tags`, `drafts_get_tag` or `drafts_add_tags`. For workspaces, the tools to call are `drafts_list_workspaces`, `drafts_get_current_workspace` and `drafts_get_workspace_drafts`. These six tools belong to Drafts, the Model Context Protocol (MCP) server listed among the Claude marketplace's plugins, which interacts with the app through AppleScript.